**Q: A Claude Sonnet 5.6 conversation already fails with `Invalid signature in thinking block` after we edited its history. Can it be rescued?**

Yes, with a one-time repair. Remove the thinking block that the Claude API's 400 names, plus each thinking block that follows it, and retry. Text and tool calls stay. If the history includes `role: "system"` messages or two consecutive messages with the same role, remove every thinking block instead.

A second option is `prefix_mismatch_behavior: "drop_block"`. It requires thinking to be on, so it can't be combined with `between_tools`, the thinking-off setting of Claude Sonnet 5.5. After recovering, stop editing earlier turns and keep the transcript append-only.